**Designing a table for finished agent work**

Henrik, a data engineer at a shipping company, wants to store a row each time his team retires an agent session on Amazon Bedrock. He has been adding columns one at a time as he spots new keys in logs.

The example 200 response of Archive Session, the beta Managed Agents endpoint on Amazon Bedrock (`POST /anthropic/v1/sessions/{session_id}/archive`), gives him the list in one place. Its top-level fields can be grouped this way:

- Identity and labels: `id`, `type`, `title`, `metadata`, `resource_arn`
- State and time: `status`, `created_at`, `updated_at`, `archived_at`
- Setup: `agent`, `environment_id`, `resources`, `working_directory`
- AWS actors: `created_by`, `execution_identity`
- Measurements: `budget`, `stats`, `usage`, `outcome_evaluations`

That is nineteen fields. In the example, `archived_at`, `budget` and `resource_arn` are `null`, so Henrik lets those columns accept nulls.